# How to let one OpenShell sandbox reach another host

The NVIDIA OpenShell demo in anthropics/claude-quickstarts (`managed-agents/self-hosted-sandboxes/openshell`) runs each Claude Managed Agents session in a sandbox whose network access is set by a policy. Network rules can be edited after a sandbox exists, whether it is running or stopped.

**1. Add the rule.** With `$sandbox` holding the sandbox's name, this command lets curl reach example.com:

```sh
openshell policy update "$sandbox" \
  --rule-name example \
  --binary /usr/bin/curl \
  --add-endpoint example.com:443:read-only:rest:enforce
```

The `read-only` part permits `GET`, `HEAD` and `OPTIONS`. A `POST` to example.com still comes back as a 403.

**2. Let the change load.** A running sandbox picks it up within about ten seconds. Adding `--wait` blocks until the change has loaded, but it times out on a stopped sandbox. A stopped sandbox is the usual case between messages, because the demo's `on-work.sh` script stops it when the worker exits.

**3. Wake the session.** Send the session another message. The sandbox belongs to the session and not to the work item, so a new work item restarts the same sandbox with a new token. The earlier stop killed every process inside but kept `/workspace` and `/tmp`. The demo's README reports that creating or restarting a sandbox took under a second in testing.

**4. Keep the rule or remove it.** The rule applies to that one sandbox and stays in place across its stops and starts. New sessions do not get it unless you add it to `policy.yaml`. To undo it:

```sh
openshell policy update "$sandbox" --remove-rule example
```